**The `claude_args` input**

`claude_args` is the input of the Claude Code Base Action (`anthropics/claude-code-base-action`) that passes flags to the Claude CLI. The examples in the action's README use it to set the allowed tools on a single line:

```yaml
claude_args: '--allowedTools "Bash(git:*),Read,Glob,Grep"'
```

When more than one flag is needed, the examples switch to a multi-line `claude_args: |` block and put each flag on its own line.